**One big tunnel or several? Consolidating MCP tunnels in Claude Enterprise**

Suppose a Claude Enterprise organization has 9 active MCP tunnels, plus a research preview tunnel left in claude.ai. A new request meets the message "Limit of 10 tunnels reached", because the cap covers every tunnel that isn't archived, and research preview tunnels are part of the count. Merging two tunnels and archiving one would make room. Test the merged tunnel against the per-tunnel maximums first.

**Routes (100).** Tunnel A has 55 routes to MCP servers and Tunnel B has 43, which makes 98. Three more routes serve OAuth authorization servers, and those count too, so the real total is 101. That merge must not go ahead. Above 100, the tunnel stack's tunnel client can't connect, and every one of its routes stops working.

**Tunnel clients (4 at a time, 3 in practice).** Every pod or host that runs the tunnel stack is one client. Two pods from A and two hosts from B would make four, with no spare place for the extra client that a change can add. Over 4, a client may connect and later be refused on reconnection. Plan for three at most across all clusters and hosts.

**Tokens (20 connect, 20 setup, counting unrevoked ones).** Tokens don't transfer, since each is tied to one tunnel. B's connect token won't admit a client to A. An Owner or Primary Owner creates tokens in claude.ai and sets their lifetimes.

**Certificate authorities (2 unrevoked).** A tunnel that already holds two, expired or not, produces "Limit of 2 certificates reached" in claude.ai, or setup fails.

Here, archiving an unused tunnel frees a place without the merge.